The IT administrator of a regional accounting practice has been asked whether the firm's Zoom subscription is ready for a contractor to connect its software to company email. He wants a checklist before the contractor starts billing hours.

The Zoom Mail reference in the partner-built Zoom plugin for Claude, published in Anthropic's knowledge-work-plugins repository, lists three prerequisites for Zoom Mail integration. The first is a Zoom Workplace account at the Pro, Standard Pro, Business or Enterprise level. The second is that Zoom Mail is enabled on that account. The third is an OAuth app that has mail scopes, the permissions that grant access to mailboxes.

The second item depends on the plan. Pro accounts have Zoom Mail enabled by default, while Business and Enterprise accounts must enable it. If the practice is on Business, the administrator has to enable Zoom Mail before the integration can work.